# The six sources of `enabledPlugins` in Claude Code

Claude Code decides whether a plugin is on by reading `enabledPlugins`, a setting that maps each plugin id to `true` or `false`. Six sources can carry such entries. In ascending order of precedence they are:

1. **`--add-dir`**: the `.claude/settings.json` or `.claude/settings.local.json` inside a directory passed with that flag.
2. **`user`**: `~/.claude/settings.json`, which applies to you in every project.
3. **`project`**: `.claude/settings.json`, which reaches everyone who clones the repository.
4. **`local`**: `.claude/settings.local.json`, which applies to you in this repository only.
5. **`flag`**: the `--settings` value given at launch, valid for this session only.
6. **`managed`**: managed settings, which reach every user the policy covers.

## The bottom and the top

An `--add-dir` entry is the weakest. It lasts for the current session only, any of the other five sources overrides it, and Claude Code can skip it until you save trust for the added directory.

A managed entry is the strongest. There, `true` force-enables a plugin and `false` blocks it, and no other source can override either value.

## Merging happens per plugin id

A higher source doesn't replace a lower source's whole `enabledPlugins` object. The sources merge key by key. For each id, Claude Code takes the value from the highest-precedence source that mentions that id. A source that is silent about the id changes nothing, so the value from below stays in effect.

Suppose your user settings turn on plugins A and B, and the project file mentions only B, setting it to `false`. Plugin B is off in that repository because `project` outranks `user`. Plugin A stays on because nothing above `user` names it.